Claude Fable 5.2 (`claude-fable-5-2`) has these prices in USD per million tokens, shown beside Claude Opus 5:

| Token type | Claude Fable 5.2 | Claude Opus 5 |
|---|---|---|
| Input | $8 | $5 |
| Output | $40 | $25 |
| Prompt cache read | $0.20 | $0.50 |
| Fast mode input | $16 | $10 |
| Fast mode output | $80 | $50 |

Cache read prices are specific to each model. On the Claude API, fast mode for Claude Mythos 5.2 costs the same as fast mode for Claude Fable 5.2.